**Models behind the observed switch rules**

`claude-opus-5`, `claude-opus-5-5`, `claude-fable-5` and `claude-fable-5-1` are the models with which the mid-conversation model-switch rules for preserved thinking were observed. Those rules describe how replayed `thinking` blocks are treated once a conversation moves to a different model. The observations were made on the Claude API and covered both modes of `prefix_mismatch_behavior`, namely `"error"` and `"drop_block"`.